# A conversation about a Cowork transcript that seemed to be missing

Two engineers at a Claude Enterprise customer were looking at an export built on Anthropic's Compliance API.

**Priya:** The export has Cowork transcripts, but not the session Tomas started from his phone yesterday.

**Dan:** Which session endpoints does it call? There are two families.

**Priya:** Only the local ones. I assumed one app meant one family.

**Dan:** Cowork is split. A Cowork session on the user's machine is a local session, captured while the user is signed in with a Claude Enterprise account. One started on claude.ai web or mobile is a remote session, so Tomas's transcript comes from the remote session endpoints.

**Priya:** What makes a session remote in general?

**Dan:** Remote sessions run in the cloud, in environments that Anthropic manages. Claude Tag sessions started in Slack belong there too, and they can also run on a self-hosted runner pool.

**Priya:** And sessions in the new projects experience? Does it matter where they run?

**Dan:** No. Those count as remote sessions wherever they run.

**Priya:** Then I'll add the remote endpoints and reuse the throttle I already have.

**Dan:** That throttle tracks the limit that all `/v1/compliance/*` endpoints share, 600 requests per minute for the parent organization. For local session calls nothing else applies. Remote session calls count against the shared limit and also carry a second request budget on top of it, so staying under 600 is not the only condition for them.